A Java job at a freight-rail operator should total Claude costs for chats that dispatchers labeled with either of two cost codes. The developer has been escaping brackets and plus signs by hand and wants to stop.

The SDK builds the URL itself. On the Claude usage and cost endpoints (beta, header `analytics-usage-cost-2026-08-24`), a filter on chat and session tags goes in the `tags` parameter, with each key and its values nested under `claude_apps`. Java and PHP spell that `claudeApps`, C# and Go use `Tags` and `ClaudeApps`, and the `ant` CLI takes `--tags`. As JSON:

```json
{"claude_apps": {"cost_code": ["CC-4410", "CC-4420"]}}
```

The project tag rules apply: values for one key combine with OR, different keys combine with AND, values are case-sensitive, and a request allows up to 20 values. The SDK encodes special characters. Keys and values still end up in the URL and can appear in request logs.